**`NVDA+6` when reading Claude Code output**

`NVDA+6` toggles whether NVDA's review cursor follows the terminal cursor. One press stops the following, and a second press turns it back on. The key matters in Claude Code's screen reader mode because Claude Code returns the terminal cursor to the prompt every time it writes new text. A screen reader that tracks the terminal cursor gets pulled back to the prompt, so turn following off to hold your place in earlier output.